**Q: I heard that Anthropic's mcp-builder skill wants a full docstring on every tool, and that its sample even says what the tool won't do. Is that accurate?**

It is. The skill's Python MCP server guide requires every tool to have a comprehensive docstring with explicit type information. Its sample, written for a `search_users` tool, opens with a summary that covers both scope and limits:

```python
async def search_users(params: UserSearchInput) -> str:
    '''
    Search for users in the Example system by name, email, or team.

    This tool searches across all user profiles in the Example platform,
    supporting partial matches and various search filters. It does NOT
    create or modify users, only searches existing ones.
```

Four labeled parts follow the summary: Args, Returns, Examples and Error Handling.